A JSON object with `"type": "external_key"` from the Claude API describes a CMEK external key config. In a sample of such an object, `id` is `"ekey_01SDCCSbTxrXDpWc1phhtcfK"`, `display_name` is `"prod-us-key"`, `geo` is `"us"`, `attachment` is `{"type": "attached"}` and `user_profile_id` is `"uprof_01SDCCSbTxrXDpWc1phhtcfK"`. The sample also holds the timestamps `created_at` and `updated_at` and a nested `provider_config` object. This is the example 200 response of the Get External Key endpoint, `GET /v1/organizations/external_keys/{external_key_id}`.